Experiments, heatmaps, funnels, polls, and visitor analytics are the five areas from which an AI assistant can draw insights through one connector on the Claude marketplace. The connector whose listing names these five areas is the Zoho PageSense MCP connector, which is described there as letting AI assistants analyze and optimize website experiences using natural language.